**Checklist: communicating one release to several groups**

A single release often needs an announcement, a note to partner teams and a message to customers. The stakeholder-update skill in Anthropic's Product Management plugin specifies the contents of each, and these lists can be used to check a draft.

**Launch announcement**
- It says what launched.
- It explains why the launch matters.
- It gives key details: scope, availability and limitations.
- It names the success metrics.
- It describes the rollout plan.
- It lists feedback channels.

**Cross-functional partner update** (for teams such as design, marketing, sales and support)
- Upcoming work that affects the partners is described.
- Each thing needed from them carries a deadline.
- Decisions that impact their team are reported.
- Areas open for their input are identified.

**Customer update**
- New items are framed as benefits.
- Items coming soon are mentioned.
- Known issues appear with workarounds.
- Readers learn how to provide feedback.
- Internal jargon is absent.

**Before sending any of them**

The skill's last workflow step, called Review and Deliver, applies after each update is generated. Claude is told to ask whether the user would like the tone, the detail level or the emphasis adjusted. It is also told to offer a format suited to the channel, which may be an email, a chat post, a doc or slides. A further offer, drafting the message for sending, depends on a chat tool being connected.